SKILL.md for the `pdf` skill, in the research-agent demo of anthropics/claude-agent-sdk-demos, is titled "PDF Processing Guide" and covers essential PDF operations. Its Python libraries include pypdf, pdfplumber and reportlab, and its command-line tools include pdftotext and qpdf. Two companion files extend it: reference.md holds advanced features, JavaScript libraries and detailed examples, while forms.md holds the instructions that Claude is told to read and follow when filling out a PDF form.